# Choosing an endpoint for listing MCP tunnel certificates

Anthropic's Admin API has a beta endpoint, List Tunnel Certificates, at `GET /v1/organizations/tunnels/{tunnel_id}/certificates`. It returns the certificates registered on one MCP tunnel. The endpoint is deprecated: `/v1/tunnels` on the Claude API supersedes it, and it will be removed after a migration window. Whether you should call it depends on whether your integration already exists.

**If you are building something new,** skip the Admin API path and use `/v1/tunnels` on the Claude API. Send the `anthropic-beta: mcp-tunnels-2026-06-22` header and authenticate with a WIF token that carries the `workspace:manage_tunnels` scope.

**If you maintain an integration that already calls the old path,** it keeps working with the `mcp-tunnels-2026-05-19` beta header and the `org:manage_tunnels` scope. That support lasts only for the migration window, so plan the move to `/v1/tunnels` before the endpoint is removed.

| | New integration | Existing integration |
|---|---|---|
| Path | `/v1/tunnels` | `/v1/organizations/tunnels/{tunnel_id}/certificates` |
| API | Claude API | Admin API |
| `anthropic-beta` value | `mcp-tunnels-2026-06-22` | `mcp-tunnels-2026-05-19` |
| Scope | `workspace:manage_tunnels` | `org:manage_tunnels` |
| Status | Recommended | Deprecated |

You can recognize an integration on the deprecated path by a request of this shape:

```bash
curl https://api.anthropic.com/v1/organizations/tunnels/$TUNNEL_ID/certificates \
    -H 'anthropic-version: 2026-10-21' \
    -H 'anthropic-beta: mcp-tunnels-2026-05-19' \
    -H "Authorization: Bearer $ANTHROPIC_API_KEY"
```

On this endpoint the `anthropic-version` header is optional, so a request without it can still be a call to the deprecated path. The URL and the `mcp-tunnels-2026-05-19` value are the reliable signs.